Thousands of archived job advertisements need category labels before a recruitment site relaunches its search. The developer's Java program sends them one at a time in a loop that calls `client.messages().create(params)`, and she is about to hand-write HTTP requests so that the work can be submitted in bulk.

Claude Platform's feature for bulk work of this kind is batch processing, also known as message batches, and the Anthropic Java SDK already supports it. The support sits one level below the messages namespace, at `client.messages().batches()`, on the same `AnthropicClient` that her loop uses:

```java
import com.anthropic.client.AnthropicClient;
import com.anthropic.client.okhttp.AnthropicOkHttpClient;

AnthropicClient client = AnthropicOkHttpClient.fromEnv();
var batches = client.messages().batches();
```

Her batch calls go through that namespace. When she later wants to list batches, she can paginate through them with the SDK as well.